The `roles[]` query parameter of List Invites (`GET /v1/organizations/invites`, in the Claude API's beta organization API) narrows the results to invites with particular roles. In a Claude Enterprise organization, its accepted values are `user`, `owner`, `primary_owner`, `membership_admin` and `managed`. Console and API organizations accept a different list, and `user` is the only value that appears in both.